Calls to a paid weather service doubled up after a vineyard's irrigation agent moved from Claude Sonnet 5.5 to Claude Sonnet 5.6. Late in long runs, the agent requests forecasts for plots it already looked up.

The agent trims its history with context editing, using the `clear_tool_uses_20250919` strategy, which clears old tool results from the conversation. Claude 5.5 and earlier models get a warning before that clearing happens. Claude Sonnet 5.6 gets none, so once a forecast has been cleared, it might fetch the same result again.

The developer should check that the agent keeps the results it still needs, for example by running a long irrigation plan and comparing what was cleared with what was requested twice. Repeat calls aren't the only risk: both Claude Sonnet 5.5 and Claude Sonnet 5.6 can make up values from results that were cleared.